Redemption of a fallback credit token usually succeeds on the first attempt. The token comes from a Claude refusal, and sending it on a retry to another model gets that retry billed at cache read prices (beta, header `fallback-credit-2026-07-01`). Some retries are rejected by the Claude API with a 400 error. The application's response to that error is to send a simpler retry, such as the original request without the partial response attached, so that the user still receives an answer.